A crossword publisher's clue generator is hard-wired to `claude-opus-5-6`, and the team is thinking about trying `claude-sonnet-5-6` for easier puzzles. One engineer fears that another model means another interface to learn, so he looks up the basics.

The Messages API, the direct prompting interface at `/v1/messages`, is available on every Claude model, so both candidates are reached through it by setting the request's `model` value. It is offered on the Claude API, Amazon Bedrock, Amazon Bedrock (bedrock-runtime), Claude Platform on AWS, Claude Models on Google Cloud (Anthropic managed and Google managed) and Microsoft Foundry. Requests to a model that is retired on the platform in use fail.

Two data handling facts complete the entry. The Messages API is eligible for HIPAA readiness. It is also eligible for zero data retention, with restrictions that apply to Covered Models.